**On iOS with the Zoom Meeting SDK, I assumed the object that creates breakout rooms also opens and closes them. Is that right?**

No, the iOS SDK splits those jobs between two helpers. In the breakout rooms reference of the Zoom plugin for Claude (partner-built, in anthropics/knowledge-work-plugins), creation belongs to `MobileRTCBOCreator`, while management belongs to `MobileRTCBOAdmin`. The admin helper opens every room with `openAllRoomsCompletion:`, places a user in a room with `assignUser:toRoom:completion:`, and shuts every room with `closeAllRoomsCompletion:`.

```objc
MobileRTCBOAdmin *boAdmin = [meetingService getAdminHelper];

[boAdmin openAllRoomsCompletion:^(NSError *error) {
    if (!error) {
        NSLog(@"Rooms opened");
    }
}];

[boAdmin assignUser:userId toRoom:roomId completion:^(NSError *error) {
    if (!error) {
        NSLog(@"User assigned");
    }
}];

[boAdmin closeAllRoomsCompletion:^(NSError *error) {
    if (!error) {
        NSLog(@"Rooms closed");
    }
}];
```